**We've built some internal plugins and skills for Claude Desktop on 3P, but we don't run a git server. I assumed a git repo was the only way to share them. Are we stuck?**

Git is only one of the options. In Claude Desktop on third-party (3P), an administrator distributes plugins and skills by setting up a plugin marketplace, and that marketplace can live in git or be served over HTTPS. If you have a file host but no git server, the HTTPS marketplace covers you. With neither a git server nor a file host, you can deploy the plugins from a directory on each device. Skills travel the same way: put them inside a plugin, then distribute the plugin.